# Catching by class and checking by value in the Claude API SDKs

Anthropic's SDKs follow two styles for identifying a Claude API error. Java, PHP and Ruby raise a class and let the handler select on it. Go and Rust hand over an error value whose contents the handler compares. The monthly spend cap shows the difference well. On the Messages API, reaching it produces a 429 that carries the error code `enforced_spend_limit_reached`, while hitting a rate limit also produces a 429. Claude Managed Agents returns the spend-cap 429 without the code.

**By class.** Each error code has a class of its own, stored apart from the status classes:

- Java: `com.anthropic.models.EnforcedSpendLimitReachedException`
- PHP: `Anthropic\EnforcedSpendLimitReachedException`
- Ruby: `Anthropic::EnforcedSpendLimitReachedError`

These are subclasses of `RateLimitException` (Java, PHP) and `RateLimitError` (Ruby), so the code class has to be listed ahead of the 429 class.

**By value in Go.** The only error type is `*anthropic.Error`. `errors.As()` fills it for any error response, and every error code has a constant.

```go
var apierr *anthropic.Error
if errors.As(err, &apierr) {
	capped := apierr.ErrorCode() == anthropic.ErrorCodeEnforcedSpendLimitReached
	is429 := apierr.StatusCode == http.StatusTooManyRequests
	log.Println(capped, is429)
}
```

A non-`nil` `err` that fails this test is a connection failure, a client timeout or a mid-stream drop.

**By value in Rust.** Guards on a match arm do the comparing, and `ErrorCode` comes from `anthropic::error`.

```rust
match err {
    CallError::Api(error) if error.error_code() == Some(&ErrorCode::EnforcedSpendLimitReached) => "spend cap",
    CallError::Api(error) if error.kind() == ApiErrorKind::RateLimit => "429",
    CallError::Api(error) if error.is_client_error() => "other 4xx",
    CallError::Api(_) => "other error response",
    _ => "no error response",
}
```

The arms widen from one code to one status, then to every 4xx, then to the unguarded arm that takes all remaining error responses.